# Worked problem: one Claude Haiku 5.5 run, two caching factors

**Setup.** Anthropic ran 79 internal scripted tasks as Claude Managed Agents sessions, five attempts each, across eight areas including memory, multiagent and long-context work. From the October 7, 2026 run of Claude Haiku 5.5 it reported a caching factor of 1.7 and also of 1.9. Explain both.

**Step 1: define the factor.** Because Claude Managed Agents caches prompts itself, the factor compares two prices for identical requests, not two settings. It is the token cost with all input at the input price (output unchanged), divided by the token cost with caching.

**Step 2: derive 1.7.** Price every session alone. For each request, bill the prior prompt as a cache read and the new tokens as a 5-minute cache write. The result is 1.7, and a second run on October 8, 2026 reproduced it.

**Step 3: derive 1.9.** Use the token counts as recorded. A task's five attempts executed side by side and read each other's cache entries, so the ratio rises to 1.9.

**Step 4: explain why both are modest.** The median session lasted 4 requests. The bulk of the input came in as tool results on request two or three, leaving only one or two later reads from the cache.

**Follow-up: do the same five attempts say anything about quality?** They are what gets graded. In three further runs on October 8 and 9, 2026, Claude Haiku 5.5 at `medium` effort passed 91% to 93% of attempts, and Claude Haiku 4.5 passed 63% on October 8. Those rates depend on the grader, Claude Sonnet 4.6, and compare the models as served rather than at equal settings.